One kind of credential in a Claude Managed Agents (beta) sandbox must not be tried out during an ownership check, because a valid request with it launches a run. Identify its owner without a request instead: ask the routine's owner, or switch into the claude.ai organization that has the routine and open Settings > Account to see the **Organization ID**. You can recognize this credential by its destination, a `/v1/claude_code/routines/` URL, which marks it as a Claude Code routine token.